**A dozen CSVs and one calculation: which Messages API tool fits?**

So here's my Monday. I have 12 CSV files, one per pump station, each with a year of flow readings, and my boss wants to know if any station ever went over its design capacity, and when. What should I reach for on the Claude API?

**Answer:** Use code execution, the Messages API tool that lets Claude write Python, run it in a container on Anthropic's side, and answer from the printed output. A question that needs math across many files is a job for code, and yours fits that description exactly. In a September 2026 demo of this same task, using a fictional consultancy's 12 files, Claude Sonnet 5 (`claude-sonnet-5`) reported that Station 7 exceeded its 600 L/s design capacity twice, in April and May 2025. Results may differ on newer models.